Priya maintains a study app in which Claude answers chemistry questions. Her home-made routine is a folder of prompt drafts named "v2," "v2-final" and "v3," and an occasional evening spent reading answers to see whether anything looks wrong. She has lost track of which draft is best.

Prompt evaluation, the automated testing of how effective a Claude prompt is, covers her routine in three ways. It lets a developer test a prompt against expected answers, compare different versions of the same prompt, and review outputs for errors.

For Priya, that means checking Claude's responses against the chemistry answers that she already knows are correct, putting her three drafts through the same tests to see which one scores best, and examining the outputs for mistakes before students see them.